# Overheard at the Whiteboard: Dates and Defaults on Claude Sonnet 4.6

**Junior:** Our trivia app runs on Claude Sonnet 4.6. It was released on February 17, 2026, so I assumed it could cover news up to then.

**Senior:** A release date says nothing direct about knowledge. Sonnet 4.6 has two cutoffs. Its training data runs to January 2026, but its reliable knowledge cutoff is August 2025. That second date marks the point through which its knowledge is most extensive and reliable.

**Junior:** Who goes later?

**Senior:** Claude Opus 5.6 and Claude Sonnet 5.6 are reliable through October 2026. Claude Fable 5.2 and Claude Haiku 5.5 are reliable through June 2026.

**Junior:** Separately, I wanted to control how long it reasons about hard questions. I found `budget_tokens`.

**Senior:** That's the manual extended thinking mode, and it's deprecated on Sonnet 4.6. The model uses adaptive thinking: it chooses how much to think, and you steer it with the effort parameter.

**Junior:** We don't set effort anywhere.

**Senior:** Then the Claude API applies the default, which is `high` for Sonnet 4.6. Note that down, because it's per model. Swap in Sonnet 5.6 and the default becomes `medium`, the same as Opus 5.6 and Haiku 5.5. Fable 5.2 defaults to `high`.

**Junior:** Are we forced to swap soon?

**Senior:** Sonnet 4.6 is listed as "Active (legacy)", so it still serves requests, and it won't be retired before February 17, 2027.